**Controlling tool use in the Claude Messages API**

When tools are supplied through the Claude Messages API, four modes of using them are available. The model can avoid tools entirely, call one specific tool, call any of the available tools, or make the decision on its own. The API has four variant types for this purpose, `ToolChoiceNone`, `ToolChoiceTool`, `ToolChoiceAny` and `ToolChoiceAuto`, and the union that holds exactly one of them is named `ToolChoice`.